**Who at Rakuten said Claude Code is "not just a tool"?**

That was Manoj Desai, Manager at Rakuten's AI Empowerment Section. His full sentence, quoted in Anthropic's case study of Rakuten's Claude Code use, reads: "Claude Code is not just a tool—it's part of our AI journey." Desai also comments in the same case study on delivery speed, saying, "Our time to market has been significantly brought down because Claude Code gives us those super powers to make executions much, much faster." Anthropic reports that Rakuten's average time to market for new features fell from 24 working days to 5 days.